A corporate paralegal has to walk the finance director through upcoming contract renewals at a meeting on Thursday. The director is not technical, and the paralegal would rather hand over a spreadsheet than a web page.

The dashboard template in Anthropic's claude-for-legal repository allows this. It lists Excel as an optional rendering, to be used where it fits. It names `tabular-review`, `renewal-tracker` and `entity-compliance`, and adds anything the user will take into a meeting or share with a non-technical stakeholder. The paralegal's renewal list qualifies as both.

Two conditions come with the option. The workbook must use the existing Excel output spec, and the formula-injection defense must be applied. That defense addresses attacker-controlled cell content executing as a spreadsheet formula.